**Tests still running, deploy already requested**

An agent on the Claude API starts a slow check through an async tool, a tool whose result can arrive long after the call. Before that check has passed, Claude calls the deploy tool, because it doesn't stop working while another call runs. Counting on Claude to read the check's result and wait would leave the deploy unguarded. The safeguard to build is enforcement in your own code: the application itself requires the passed check before deploying. Refunds and payments that need an approval first get the same treatment.